# Decision guide: is this Claude session inside the HIPAA configuration?

This guide is for a Claude Enterprise organization that has the unified HIPAA configuration and a Business Associate Agreement (BAA) with Anthropic. The answer for a given tool depends largely on where the session runs.

**Is it a local session?** "(local mode)" names a session that is local and does not run in the cloud. Three places qualify: Cowork in Claude Desktop, Claude Code in the Code tab of Claude Desktop, and Claude Code in the terminal. The unified configuration includes both Claude Code (local mode) and Cowork (local mode).

**Is it an editor extension?** The Claude Code extensions for VS Code and JetBrains are not part of (local mode). They keep working after the HIPAA configuration is applied, but the BAA doesn't cover them. A working extension is therefore no evidence of coverage.

**Does it run in the cloud?** Claude Code cloud sessions and scheduled tasks that run in the cloud are included in the unified configuration. Cowork in the cloud outside unified Claude is excluded.

**Is it chat, unified Claude or Remote Control?** All three are included.

**Is Claude Desktop deployed on a third-party platform?** The HIPAA configuration doesn't apply to Claude Desktop on third-party platforms.

Inclusion does not mean that every feature stays available, because the configuration restricts features in the products it includes. For a tool this guide doesn't settle, Anthropic's HIPAA-ready offering Implementation Guide has the full list of Eligible Services.